No complaints came back from the mail check, so an engineer at a museum-ticketing vendor concluded that the configuration of her self-hosted Claude Managed Agents server was sound. A colleague pointed out that she had looked in only one of two places.

The `check-mail` command shows the mail-related settings errors, such as `the server answered 535`. The server log shows all of the settings errors: the mail ones, plus `console.url is not an https URL`, `console.url carries a path`, and `a key is written twice` for the settings file. For the full picture she reads the log, and she does it before restarting the server.

On Docker Compose:

```bash
docker compose logs migrate cma-server
```

On Kubernetes:

```bash
kubectl -n cma-server logs -l anthropic.com/role=server --tail=-1 --prefix
```